**Losing gateway variables in a TypeScript Agent SDK call**

Variables for an LLM gateway, the proxy that an organization runs between Claude Code and the model provider, can disappear when a TypeScript Agent SDK program passes its own environment to `query`. The spawned Claude Code process normally inherits everything from its parent, but a custom environment is a full replacement rather than an addition. The option responsible is `options.env`, and the fix is to spread `process.env` into it:

```ts
const result = query({
  prompt: "...",
  options: {
    env: {
      ...process.env,
      ANTHROPIC_BASE_URL: "https://llm-gateway.example.com",
      ANTHROPIC_AUTH_TOKEN: process.env.GATEWAY_KEY,
    },
  },
})
```